While you create a workspace with Enterprise Frontier Safeguards (EFS) enabled, or while you switch EFS on for that workspace, watch for one thing in the Claude Console. At those moments it might ask about your end users. Seeing the question isn't guaranteed. If it doesn't come up and your Claude Platform application lacks an approved whole-application profile, you create an `application` user profile and request EFS approval for it.